**Code review: rotating a vault credential in Java**

A pull request adds token rotation to a service built on Claude Managed Agents (beta) with the Anthropic Java SDK. The service keeps an MCP OAuth credential in a vault, the store from which sessions get MCP server credentials. The author copied the creation code and renamed the call:

```java
// Submitted version (incorrect)
client.beta().vaults().credentials().update(vault.id(),
    CredentialUpdateParams.builder()
        .auth(BetaManagedAgentsMcpOAuthCreateParams.builder()
            .accessToken("xoxp-new-...")
            .expiresAt("2026-05-15T00:00:00Z")
            .build())
        .build());
```

**Comment 1: wrong positional ID.** Creating a credential takes the vault ID first, but updating one does not. `update` expects `credential.id()` in that position, and the vault is identified inside the builder through `.vaultId(vault.id())`, which is missing here.

**Comment 2: wrong auth class.** Updates have their own types. Use `BetaManagedAgentsMcpOAuthUpdateParams` for the auth object, and if the refresh token changed as well, nest a `BetaManagedAgentsMcpOAuthRefreshUpdateParams` under `.refresh(...)`. Both of them, like `CredentialUpdateParams`, are imported from `com.anthropic.models.beta.vaults.credentials`.

**Comment 3: expiry type.** `expiresAt` is given a `java.time.OffsetDateTime` when updating, exactly as when creating. Wrap the timestamp in `OffsetDateTime.parse(...)`.

Corrected version:

```java
import com.anthropic.models.beta.vaults.credentials.BetaManagedAgentsMcpOAuthRefreshUpdateParams;
import com.anthropic.models.beta.vaults.credentials.BetaManagedAgentsMcpOAuthUpdateParams;
import com.anthropic.models.beta.vaults.credentials.CredentialUpdateParams;
import java.time.OffsetDateTime;

client.beta().vaults().credentials().update(credential.id(),
    CredentialUpdateParams.builder()
        .vaultId(vault.id())
        .auth(BetaManagedAgentsMcpOAuthUpdateParams.builder()
            .accessToken("xoxp-new-...")
            .expiresAt(OffsetDateTime.parse("2026-05-15T00:00:00Z"))
            .refresh(BetaManagedAgentsMcpOAuthRefreshUpdateParams.builder()
                .refreshToken("xoxe-1-new-...")
                .build())
            .build())
        .build());
```